Build commands, directory layout, monorepo structure, coding conventions and team norms all fit, in Anthropic's guidance, in a file that Claude Code loads when a session starts. That file is read once, cached for the session, and read again after the conversation is compacted. The price is high context cost, because each line uses tokens even when it has nothing to do with the task. This markdown file, shared in the repository and/or saved locally for personal project preferences, is the root CLAUDE.md.